**Q: I compute the lifetime of Claude uploads from a user setting, so values like 1800 or 5400.5 are possible. What range do I validate against?**

The Files API's `expires_in_seconds` takes a whole number from 3,600 (1 hour) to 7,776,000 (90 days). Both of your examples fall outside that rule: 1800 is under the minimum, and 5400.5 isn't a whole number. Round the value and keep it within those bounds before calling `client.files.upload`.

The countdown starts at the upload, not at first use. The expiry also can't be changed later, so a user who edits the setting afterward doesn't alter files already uploaded. A message referencing an expired file fails, and expiry isn't a guaranteed-deletion control.